Organization-scoped personal or service account keys come with an extra requirement in the Anthropic PHP SDK. Requests to the Claude API that authenticate with such a key need the workspace ID set in the `anthropic-workspace-id` request header. The SDK provides a per-request option for selecting the workspace. Workload Identity Federation is also among the authentication options available to the PHP SDK.